The art director of a small game studio, Tomasz, wrote a single checklist for "responsible AI use" and applied it to every task his team handles. It fits some tasks poorly, and in planning meetings people still lack shared words for what they are deciding about AI.

The Claude Academy course "AI Fluency for Creative Work" speaks to both problems in Lesson 7, "AI roles as Delegation outcomes." It presents five AI roles, named No AI, Consultant, Tool Builder, Co-Creator and Medium, as a vocabulary for decisions. Tomasz's team can use those five names when choosing how AI will figure in a task. The lesson also holds that each role has its own Diligence profile. That gives Tomasz a reason to name the role for each task first and to consider Diligence for that role, instead of assuming that one list suits all five.